**Q: I figured Managed Agents on Amazon Bedrock could always make the working directory I asked for. Why did my session report `working_directory_error`?**

That depends on permissions. In the beta Claude Managed Agents API on Amazon Bedrock, `working_directory_error` means the session's `working_directory` does not exist and the user that the session's tools run as is not permitted to create it. The error comes in a `session.error` event, and its `path` field shows the `working_directory`, or null when it could not be identified.

Sending another message won't help, because a retry cannot clear this error. Your options are to create a new session with another path or to change the sandbox.